Three kinds of participants can take part in giving agents traceable, scoped access: the agent platform that issues a grant, the MCP server that accepts it, and the identity provider positioned between agents and MCP servers. Adoption is open to any platform, server or provider of these kinds, because the specification is an open standard. Its name is Workload Authorization Grant (WAG), and it is built on OAuth.